**Q: My manager wants a dashboard showing how our developers use Claude Code. I'm new to the Claude API and not sure where that data would even come from. Any pointers?**

The Claude API has an endpoint for this, called Get Claude Code Usage Report. You call it with a GET request:

```
GET /v1/organizations/usage_report/claude_code
```

The response holds usage metrics for Claude Code users, aggregated by day. Anthropic's beta API reference describes the endpoint as enabling organizations to analyze developer productivity and build custom dashboards, which matches what your manager is asking for. Because the metrics are daily aggregates, your dashboard would work with day-level numbers. The neighboring Messages usage report carries a [Legacy] label, but the Claude Code report is listed without one.